**Server tools, programmatic tool calling and the results message**

A server tool call that has no result yet and programmatic tool calling each restrict the user message that returns tool results to the Claude API. If Claude's turn included either one, that message must hold `tool_result` blocks and nothing more. The usual practice of relaying a user's typed words as a text block after the last `tool_result` doesn't apply in those turns. Keep the text and add it to the next user message.